# Design note: who enforces Claude Code isolation in an organization

Any developer may opt into a sandbox. Making isolation mandatory is a separate problem, and the available tools depend on the approach.

| Approach | Enforced by | How it is distributed |
| :- | :- | :- |
| Built-in Bash sandbox | Claude Code itself | `sandbox` keys in managed settings |
| Dev container | Device management or software allowlisting | Example dev container committed to repositories |
| Custom container or VM | Device management or software allowlisting | An approved image containing Claude Code |

**Built-in Bash sandbox.** No other approach is enforced by Claude Code. Managed settings carry the `sandbox` keys in one of two ways: a file that your MDM manages, or server-managed settings sent from claude.ai. Begin with the example sandbox policy. This sandbox covers Bash, PowerShell, and Monitor tool commands and their child processes. Built-in file tools, MCP servers, and hooks still run directly on the host, and native Windows is not supported.

**Dev containers.** A committed dev container gives the team a uniform environment. Because Claude Code runs without a container too, the commit is a convention. Preventing use outside the container is a job for device management or software allowlisting tools.

**Custom containers and VMs.** Ship Claude Code in the approved image, and use the same two kinds of tools to prevent installation anywhere else.

**Combining layers.** The Bash sandbox can run inside a container for per-command limits. If the container is unprivileged, it needs `enableWeakerNestedSandbox`, a setting explained under the error `Can't mount proc on /newroot/proc`.